**Q: Zoom refresh tokens always last 90 days, so I can hard-code that, can't I?**

That isn't a safe assumption. In Zoom's User Authorization OAuth (grant type `authorization_code`), the access token lasts 1 hour, but the lifetime of the refresh token, which an app uses to get new access tokens, varies. The OAuth flows guide in the Zoom plugin, a partner-built Claude plugin in the anthropics/knowledge-work-plugins repository, says about 90 days is common for some user-based flows and advises treating it as changeable behavior. Ninety days is a typical figure for some flows, and the guide does not present it as a fixed rule.